A city transit analyst named Rosa wants a program that takes ridership numbers, charts them, checks an outside weather service and returns results in a fixed format that her dashboard can parse. She wants to control every part of the design herself.

The Messages API on the Claude Platform gives developers access to Claude's frontier models "to build with full control and customization." Three of its capabilities cover her list. Code execution runs Python code, creates visualizations and analyzes data in API calls, which handles the charts. Tool use lets Claude interact with hundreds of external tools and APIs so it can perform a wider range of tasks, which is the route to the weather service. Structured outputs ensure that Claude's responses conform to a JSON schema that she supplies, so the dashboard receives the shape it expects.